**`helm upgrade` repeated after a failed tunnel upgrade**

`helm upgrade`, run again exactly as before, is the way to rerun setup when an upgrade of a Claude Enterprise MCP tunnel failed on Helm. The release stays installed. For any case that is neither a failed upgrade nor a failed first install, also leave the release installed, and apply the change. There, an install that uses your own certificate authority (CA) adds `--set setup.force=true` after `-f values.yaml` to run setup:

```bash
-f values.yaml --set setup.force=true
```